A request that a developer built correctly can be refused with a 400 error after a corporate proxy removes a header it doesn't recognize. This happens in the Claude API, with models that have preserved thinking, when the body still contains `thinking.block_binding` but the matching beta has been taken out along the way. An intermediary should never forward that setting while discarding its header. The value to preserve inside `anthropic-beta` is `thinking-binding-controls-2026-08-01`.